Member removal and disabling an identity provider account are the two ways to keep someone out of a Claude Enterprise organization, which a sign-out alone does not do. Disabling the account is an option if the organization requires single sign-on; it stops new sign-ins but leaves the person in the member list. Removal (`DELETE /v1/organizations/users/{user_id}` in the Admin API) has a catch: if the identity provider account stays active, automatic provisioning can add the person back at their next sign-in.